Anthropic's commerce agents blueprint is a working reference for building commerce agents with Claude. Anthropic announced it in a changelog entry dated Sep 2, 2026, titled "Build shopping and merchant agents from a working blueprint." With the blueprint available, a developer can build a shopping agent, which acts for the customer, or a merchant agent, which acts for the store, by starting from a working reference instead of from nothing.